Giving Claude access to Zoom whiteboards through the partner-built Zoom plugin requires putting a token where the bundled Whiteboard MCP (Model Context Protocol) connector looks for it. The plugin's README exports a separate variable for each bundled Zoom surface, including `ZOOM_MCP_ACCESS_TOKEN` and `ZOOM_DOCS_MCP_ACCESS_TOKEN`. For the Whiteboard connector, the `zoom-mcp/whiteboard` skill names the expected variable as `ZOOM_WHITEBOARD_MCP_ACCESS_TOKEN`.